**I read that a Managed Agents session freezes everything but tools and MCP servers, so I've been recreating sessions just to retitle them. Is that really necessary?**

No, you've read the rule too broadly. In Claude Managed Agents, the statement that only `tools` and `mcp_servers` can change after creation is about agent-configuration fields. The ones it locks are `model`, `system` and `skills`.

A session's `title`, `metadata` and `budget` aren't covered by that rule. They have their own session-update paths, so you can retitle a session, edit its metadata or adjust its budget without creating a new one. When you set a budget, note that the amount is in cents, so "500" means $5. One more field is locked for a separate reason: `vault_ids` is create-only.